**Briefing: the UI5 plugin in the Claude marketplace**

UI5 is a plugin that Claude's marketplace lists at claude.com/marketplace/plugins/ui5. It supports development with SAPUI5 and OpenUI5, and its listing uses the short name "UI5" for the projects, the linter and the development work that it covers. The listing describes the plugin in two ways, once as a "SAPUI5 / OpenUI5 plugin for coding agents" and once as a "SAPUI5 / OpenUI5 plugin for Claude."

According to the listing, the plugin's abilities fall into four areas:

1. **Projects.** The plugin creates UI5 projects, and it also validates them.
2. **Reference material.** It accesses API documentation.
3. **Linting.** It runs the UI5 linter. A linter is a tool that checks source code for problems.
4. **Guidance.** It retrieves development guidelines and best practices for UI5 development.

Two of these areas act on a project: one creates and validates it, and the other runs the linter. The remaining two bring information into the work, namely the API documentation and the guidelines with their best practices. A developer who uses Claude on a SAPUI5 or OpenUI5 project therefore gets both kinds of help from a single plugin.

The marketplace page for UI5 also offers a "View source" link to the plugin's source, and it showed an install count of 1,853.